**`capabilities.tools` in a Claude Code channel**

`capabilities.tools` is the standard MCP tool capability, and in a Claude Code channel (research preview) it is for two-way channels only. Its value is always `{}`, set beside the channel capability in the TypeScript `Server` constructor:

```ts
import { Server } from '@modelcontextprotocol/sdk/server/index.js'

const mcp = new Server(
  { name: 'your-channel', version: '0.0.1' },
  {
    capabilities: {
      experimental: { 'claude/channel': {} },
      tools: {},
    },
    instructions: 'Messages arrive as <channel source="your-channel" ...>. Reply with the reply tool.',
  },
)
```

A two-way channel exposes a reply tool so Claude can send messages back. A one-way channel omits `capabilities.tools`.